A license, a credit or a narrower removal can sometimes settle a DMCA takedown as a business matter. Pursuing one starts with an outreach letter to the sender and carries conditions: the content remains down while the parties talk, and the recipient holds back any §512(g)(3) counter-notice as long as talks are live. Care with settlement communications is needed too, since under FRE 408 or its equivalent a label does not supply protection, which depends on substance and context. The takedown skill in Anthropic's claude-for-legal ip-legal plugin presents this route as Option C of its respond mode.